# Decision guide: where pagination fits in an MCP integration

Pagination in the Model Context Protocol (MCP) splits a long list into pages linked by a cursor, a token that marks a position in the results. The questions below follow specification version 2026-07-28.

**Is the operation one that can be paginated?**
Pagination is supported by `tools/list` for available tools, `prompts/list` for available prompts, `resources/list` for available resources and `resources/templates/list` for resource templates.

**Does the connection cross the internet?**
Pagination is especially important when connecting to external services over the internet. A remote server with a long list is the clearest case for it.

**Is the integration local?**
Running locally does not remove the benefit. With large data sets, pagination helps a local integration avoid performance issues.

**Are you building the server?**
Choosing to paginate brings two recommendations. The cursors you hand out SHOULD be stable, and an invalid cursor SHOULD be handled gracefully.

**Are you building the client?**
Plan for both outcomes, since a client SHOULD support paginated as well as non-paginated flows. One routine can serve the two cases:

1. Send the list request without a cursor.
2. Read the page of results and look for `nextCursor`.
3. If a cursor came back, send another list request with it and return to step 2.
4. If `nextCursor` is missing, stop, because a client SHOULD take that as the end of results.

A server that answers in a single response simply reaches step 4 on the first pass.